**Outside tools versus code that runs inside Claude Code**

A DevOps lead, Henrik, has already extended Claude Code with a script that fires on events, a skill, a status line, and an MCP server. Now he wants clickable buttons beside the transcript, and nothing in his setup can produce them.

The limit comes from where those extensions run. Settings hooks (event-driven shell commands, HTTP requests, or prompts configured in a settings file), skills, status lines, and MCP servers all work from outside Claude Code: each runs a script or gives Claude text or tools. A mod, which is a plugin of JavaScript or TypeScript event handlers, runs inside Claude Code and can do things they can't, including drawing a pane with buttons. For other ideas, Henrik should first check whether a settings hook, a skill, or an MCP server already does the job, and compare before writing a mod.